While chatting with Claude Code, a freelance developer presses `←` and then starts a new task in a client's repository. He had put `auto` as the default mode in that repository's `.claude/settings.json`, yet the task doesn't get its mode from that entry.

Pressing `←` backgrounds the conversation and opens agent view, the research preview for managing background sessions. For a session dispatched from a view opened that way, Claude Code takes the permission mode from the first source that applies: the target directory's `permissions.defaultMode`, and otherwise the mode of the session he came from.

Two values carry a restriction. A `defaultMode` of `auto` or `bypassPermissions` takes effect only from managed settings, a `--settings` file, or `~/.claude/settings.json`. His project file isn't among those places. To have `auto` apply, he moves the setting to one of them, such as `~/.claude/settings.json`.